**Is my user `settings.json` copied as is when the TypeScript Agent SDK resumes from a session store?**

It's copied with some keys removed. A run resumed from a `SessionStore` executes under a temporary config directory, and the TypeScript Claude Agent SDK strips the settings that misbehave there:

- `enabledPlugins`
- `extraKnownMarketplaces`
- `additionalMarketplaces`, the alias of `extraKnownMarketplaces`
- any `CLAUDE_CONFIG_DIR` in the file's `env` block

Two version boundaries matter. Before Agent SDK v0.3.232, the SDK didn't strip the `additionalMarketplaces` alias. Before v0.3.222, it didn't copy the user `settings.json` at all, only credentials and `.claude.json`. Auth configured in settings, such as `apiKeyHelper`, works on versions that copy the file.